Law students joining a clinic that uses Anthropic's legal-clinic plugin onboard with `/ramp` and leave clinic setup to their supervising professor. The setup interview carries an instruction for Claude to match: when the user isn't the supervising attorney, Claude is to stop and redirect. This professor-only interview is the cold-start-interview skill, found in the legal-clinic plugin of the claude-for-legal GitHub repository.